Before a first meeting with an unfamiliar supplier, a procurement officer needs the basics: what the business actually does, who buys from it, and how large and well funded it is. The `/competitive-analysis` slash command in the research-agent demo (anthropics/claude-agent-sdk-demos) asks for this in the first part of its five-part framework, titled Company/Product Overview. That part lists three topics. The first is what the company does and its core value proposition. The second is its target market and customer segments. The third is company size, funding and key milestones. The officer runs `/competitive-analysis` with the supplier's name, and the command's instructions direct the agent to address these points before the framework turns to products and market standing.